**Q: We've piled up organization plugins that nobody needs anymore. With the Anthropic TypeScript SDK, how do I see everything we have and get rid of the stale ones?**

Two methods on `client.organization.plugins` cover the cleanup. `list` shows the organization's plugins, and `delete` removes one by its ID:

```ts
const plugins = await client.organization.plugins.list({ ...params });
const deleted = await client.organization.plugins.delete(pluginID);
```

In the Anthropic TypeScript SDK, `list({ ...params })` sends GET /v1/organizations/plugins and returns a `PluginsPageCursor`. `delete(pluginID)` sends DELETE /v1/organizations/plugins/{plugin_id} and returns a `DeletedPlugin` rather than a `Plugin`. The signatures differ: `list` takes a params object and no ID, while `delete` takes the plugin ID alone, with no params object.